Asked what his team was trying to achieve over the next two weeks, a platform engineering manager recited a list of nine tickets and realized he could not summarize them. He wants a test for whether the plan has a direction.

The `/sprint-planning` skill in Anthropic's product-management plugin (repository anthropics/knowledge-work-plugins) offers one in its tips. It recommends one clear sprint goal and explains why: "If you can't state it in one sentence, the sprint is unfocused." The skill's plan template reserves a line for this near the top:

```markdown
**Sprint Goal:** [One clear sentence about what success looks like]
```

He tries to fill that line with a single sentence describing success. By the skill's reasoning, failing to do so means the sprint is unfocused.